**Q: I assumed the lone `--` in `claude mcp add` examples was just styling and dropped it. Now my server's port flag seems to confuse Claude Code. Related?**

Very likely, because the double dash does real work. For a local stdio MCP server, it marks where Claude Code's own options (`--transport`, `--env`, `--scope` and the like) end and where the server's launch command begins. Whatever follows it is passed to the server untouched:

```bash
claude mcp add --env KEY=value --transport stdio myserver -- python server.py --port 8080
```

This runs `python server.py --port 8080` with `KEY=value` in the environment. Remove the `--`, and Claude Code tries to parse `--port` as one of its own options. Restore the separator ahead of `python`.